**Q: We skipped the payment screen and launched Claude Tag anyway. People tag it in channels and get nothing back. What gives?**

An unfunded balance would explain it. Claude Tag, which is Claude working in your team's Slack, runs on usage credits: its channel messages and tool actions draw from your organization's usage balance. Setup lets you skip the Buy usage credits step, but Claude Tag then stays silent in channels until the balance is funded. On a Team plan in particular, a funded usage balance is a prerequisite for channel replies. You don't need the setup screen to fix this, because you can fund the balance later from the Usage page.